**Q: Bedrock + Claude Opus 5.6 + the TypeScript SDK browser toolset. Supported?**

No. Claude Opus 5.6 isn't among the Amazon Bedrock models for the browser and computer use SDK toolsets, and neither are Claude Fable 5.2, Claude Mythos 5.2, or Claude Sonnet 5.6.

These Python and TypeScript SDK toolsets let Claude work in a browser or on a desktop via your driver. On Bedrock they are in beta through the Messages API for ten models: Claude Fable 5.1, Mythos 5.1, Fable 5, Mythos 5, Opus 5.5, Opus 5, Opus 4.8, Sonnet 5.5, Sonnet 5, and Haiku 5.5. If you want an Opus model on Bedrock, pick Opus 5.5, Opus 5, or Opus 4.8. Opus 5.6 does support the toolsets elsewhere, including the Claude API and Claude Platform on AWS.